**HTTP 400 on requests that return thinking blocks**

A 400 error from the Claude API on a request that sends thinking blocks back can trace to an edit made earlier in the conversation, when the model is one with preserved thinking. Thinking blocks are the reasoning content that Claude returns and the application passes back on later turns. Changing the tools, the system prompt or an earlier message can trigger the rejection. On these models, therefore, modifying prior content carries a risk beyond a prompt cache miss: the call itself may fail.